**Q: I've let my Claude Managed Agents agent delegate to itself with `{"type": "self"}`. What should the system prompt say about it?**

Tell it when to split the work, how to size each piece, and what to do with the results. In a Managed Agents (beta) multiagent session, the coordinator receives delegation tools automatically and decides when to use them, and the `system` prompt is where you guide that decision. A research agent might use:

"You are a research assistant. When a request splits into independent sub-questions, delegate each to a copy of yourself, one self-contained task per copy, then verify and combine their reports."

That wording gives every copy exactly one self-contained task and keeps verification and combining with the coordinator. With dynamic workflows enabled, add a line saying when to start a workflow run.